Before moving a library's reference-desk chatbot to a different provider, its Ruby maintainer asks whether declined Claude Fable 5.2 (`claude-fable-5-2`) requests will still be handed to a second model afterwards.

The answer depends on the new provider, because the Anthropic Ruby SDK has two refusal fallback mechanisms, both on the beta messages path.

If the provider supports server-side fallbacks, the request keeps carrying the parameter, for example `fallbacks: [{model: "claude-opus-4-8"}]`, with the beta header `server-side-fallback-2026-07-01`.

If it does not, the maintainer removes `fallbacks` and the SDK performs the retry. The client is created with `middleware: [Anthropic::BetaRefusalFallbackMiddleware.new([{model: ...}])]`, using that provider's model ID. Each `client.beta.messages` call then gets `request_options: {fallback_state: state}`, where `state` is one `Anthropic::BetaFallbackState.new` per conversation.

Fallbacks are opt-in, so a chatbot with neither mechanism configured stops at the refusal.